**When a tagging script should stop early**

A script that manages project tags through the Claude Admin API (beta) should halt when its first request comes back with a `404` error, without going on to individual projects or values. That first request, repeated each time the script runs, fetches the organization's tag keys. It is `GET /project_tag_keys` under `https://api.anthropic.com/v1/organizations/apps`, the endpoint named List Project Tag Keys.